Whether a Claude Tag channel manager may rotate a credential or switch a plugin off depends on who made the bundle holding it. Bundles that Claude created for the Slack channel, or that the manager created for it, are open for adding, rotating, testing and removing credentials and for toggling plugins. A bundle from an Owner or a Claude Tag admin is off limits, as is one shared with other channels. A channel without a bundle lets the manager make one. This Enterprise plan role works through **Access bundles** on the Configure page.